# Worked example: attributing Claude Code costs in the Claude Console

Priya administers an organization that uses Claude Code through the Claude Console. Her manager wants to know what each developer is spending.

**1. She notices a workspace she never made.** It is called "Claude Code". The Console added it automatically the first time a teammate signed in and Claude Code created an API key for them. It exists only for Claude Code authentication and usage, and Priya can't create keys for it.

**2. She opens the Cost page and sees an entry named No API key.** That entry includes Claude Code usage by developers who signed in without an API key. The Usage page has the same entry.

**3. She breaks the total down by person.** Setting **Group by** to **User** shows each individual's usage, on either the Cost or the Usage page. This works for Priya because her role is Admin; grouping by user requires a role that can see every member and workspace.

**4. One row reads No user.** It holds usage that isn't tied to a person. In Priya's organization, a service account produced it.

**5. Her manager asks about output as well as cost.** The Console dashboard lists both spend and lines accepted for each member, so she shares those figures.

**6. The request becomes a daily one.** To automate it, she turns to the Claude Code Analytics API, which returns per-user metrics for each day programmatically. She authenticates with an Admin API key.